**Q: We reach Claude through Microsoft Foundry. I believe message threads work there too, not only on Anthropic's own API. Correct?**

Correct. As of Anthropic's November 2, 2026 announcement, message threads are in public beta on four platforms: the Claude API, Claude Platform on AWS, Claude Models on Google Cloud (Anthropic managed), and Claude in Microsoft Foundry. For Google Cloud, the listed offering is the Anthropic managed one. Message threads let a long conversation or agent loop send the full history once, then send only the new messages and the ID of the previous response on each later turn. The feature's status on all four platforms is public beta.